**`api/webhook.ts` in the Vercel self-hosted sandbox quickstart**

`api/webhook.ts` is the Vercel Function at the front of the Vercel self-hosted sandbox quickstart, found in anthropics/claude-quickstarts under `managed-agents/self-hosted-sandboxes/vercel`. It receives Anthropic's `session.status_run_started` webhook for managed-agent sessions. The file exports only `POST`, caps the request body at 1 MiB and checks the webhook signature, using `client.beta.webhooks.unwrap()`. After verification it polls the self-hosted environment's work queue and acks each claimed work item, repeating until the queue is empty. The loop handles 25 items at most.